**How a long conversation can lose information on Claude Opus 5.6**

Information can vanish from an agent's conversation in two ways that raise no API error. A summary may end abruptly or fail to appear when `max_tokens` is set low, because Claude Opus 5.6's summaries run longer than Claude Opus 5.5's; that is compaction, and the remedy is a limit with space for the summary. Old tool results may be cleared with no warning to the model, unlike on Claude Opus 5.5; that is context editing, and the agent must save what it needs beforehand. Both features are beta.